**`resourceDomains` in `_meta.ui.csp`**

`resourceDomains` is an array of origins in the CSP allowlist, `_meta.ui.csp`, of an MCP App's UI resource. An app rendered in Claude uses it to let the host font files load:

```ts
csp: { resourceDomains: ["https://assets.claude.ai"] }
```

Its effect is not limited to fonts. Every origin listed there is also added to the `script-src` and `style-src` directives, so an origin allowlisted for fonts can serve executable code as well. Keep the array to origins you trust with that.